**One line versus one paragraph between two tool calls**

Suppose Claude Opus 5.6 is working through a task with tools on the Messages API. After the first call it writes a single brief sentence, and after the second it writes a full paragraph about what it found. The brief sentence reaches your code in a `text` block. The paragraph goes into a `thinking` block, which is empty under default settings, so its content isn't visible. Any between-tool text that exceeds a sentence or two is handled like the paragraph, and the name for it is a progress update.